Hannah has just finished adding the last two Python methods, `list_prompts` and `get_prompt`, to the example client in the Claude Academy course on Claude with Google Cloud's Vertex AI. She wants to check that they work without writing a separate test script.

The CLI of that example MCP (Model Context Protocol) client is the place to test. Typing a forward slash makes the available MCP prompts, the reusable message sets defined on the server, appear as commands. When Hannah selects one such as "format", the CLI asks her to choose values for any required arguments, which in this case means picking the document to format. From there the prompt is retrieved with her choice interpolated, the complete prompt goes to Claude, and the formatted result comes back.